Several customers of a translation agency's subtitle-formatting agent now run jobs at the same time. The developer's single tool-running process, left over from a laptop trial, executes every job's commands in one place.

On a self-hosted Claude Managed Agents server, that kind of worker (the process that runs an agent's tools) is meant only for a local experiment. For anything else, start one container for each session, for example from a spawn script, and run `ant beta:worker run` inside it.

The layout follows the standard self-hosted sandbox setup, with three changes:

1. Leave `ANTHROPIC_ENVIRONMENT_KEY` out of the container, because the server accepts that key for every session in the environment.
2. Pass the work item's secret instead, which the server accepts for that one session only.
3. Set `ANTHROPIC_BASE_URL` to a server address that the container can reach.